**Escalation, origin and an auto-generated number: which Salesforce object?**

An escalation flag called `IsEscalated`, a closed flag called `IsClosed`, and fields named `Origin`, `Reason` and `Priority` all belong to one Salesforce object type. It also has `Subject`, `Description`, `Status`, `Type`, `AccountId`, `ContactId` and `OwnerId`, plus an identifier that is generated automatically, `CaseNumber`. The object is `Case`, and this field list comes from the Salesforce REST API reference kept in the salesforce-api skill of anthropics/claude-tag-plugins.